Priya runs operations reporting at a mid-sized firm, and her manager has asked a narrow question: which of the organization's chat projects saw activity last Tuesday, and how did that activity break down from one project to the next? She wants the answer split by project and limited to that single date.

The Claude API has an endpoint for this, named Get Chat Project Usage. It returns per-project activity for a given day, which matches both parts of her manager's question. She calls it with the GET method on this path:

```
GET /v1/organizations/analytics/apps/chat/projects
```

The endpoint uses cursor-based pagination, meaning that results are divided into pages and a cursor, a marker of position in the results, is used to move from one page to the next. Priya therefore writes her script to keep following the cursor instead of assuming that the first response holds every project.